After a model upgrade, a bookkeeping firm's agent stopped working. It used to type receipts into an old accounting program by looking at the screen; now the requests are rejected. The only change was a switch to Claude Opus 5.6 on Claude Models on Google Cloud (Anthropic managed).

Computer use is available on this platform, and the tool version is the cause. Claude Opus 5.6, Claude Sonnet 5.6, Claude Fable 5.2 and Claude Mythos 5.2 reject `computer_20251124` here. The fix is to use `computer_toolset_20260801` instead.

For Claude Fable 5.2 and Claude Mythos 5.2 the rejection isn't local to this platform: they reject `computer_20251124` everywhere except Amazon Bedrock. Beyond these four cases, which computer use tool versions the Anthropic-managed platform accepts is unconfirmed, so the firm tests any other model and version pairing before relying on it.